A licensing manager at a wireless equipment maker is preparing for a dispute that touches both the United States and Germany. Patent texts alone will not be enough: she also needs technical standards, published papers and earlier rulings.

DeepIP's connector for Claude reaches beyond patents into these materials. According to its Claude marketplace listing, it lets Claude search decisions of the PTAB, the Patent Trial and Appeal Board at the United States Patent and Trademark Office (USPTO). It also lets Claude search telecom standards documents, non-patent literature, and case law, including German federal case law (German RIS).

The connector's tool list includes `searchPtabDecisions`, `searchStandards`, `searchNpl`, `searchCaseLaw` and `searchGermanCaseLaw`, plus `getPtabDecision` and `getGermanCaseLaw`. All of them are read-only retrieval. She gains access by adding DeepIP's regional URL as a custom connector in Claude and signing in with a DeepIP account.